**Q: Can I preview what my students will get before turning them loose on a new legal-clinic guide?**

You can. Once it has written the practice-area guide, the `/legal-clinic:build-guide` skill in Anthropic's claude-for-legal repository offers a test run of `/legal-clinic:draft` with a sample client letter. The run uses the pedagogy posture you configured, which is the `assist`, `guide` or `teach` setting for how much the skill does versus the student. The test is optional. If you accept, the skill tells Claude to simulate the drafting skill reading your new guide and producing output under that posture, walking through one full cycle so that you see what a student would see.